Clearing the `workflows` member with `null` looks like a way to switch dynamic workflows off on a Claude Managed Agents (beta) agent, but it leaves them on. In an `agents.update()` on a `multiagent_20261001` block, `null` means "go back to the default", and enabled is the default here. Disabling takes an explicit type, and it lasts until another update enables workflows again. The member to send inside the `multiagent` block, shown as JSON, is:

```json
"workflows": {"type": "disabled"}
```